Draft night is the busiest evening of the year for a fantasy-football app, whose pick advisor has handled the rush on `claude-opus-5` without trouble. The team plans to switch it to `claude-fable-5-2` a week beforehand and assumes the same headroom will be there.

That assumption needs checking. Claude Fable 5.2 has its own rate limit, separate from the one for Claude Opus 5, and its token limits are lower at each tier. Staying in the same tier doesn't preserve the old token allowance, so a load that fit on Claude Opus 5 may not fit on Claude Fable 5.2.

The step to take is to check the rate limits before any production traffic moves, and to compare the Claude Fable 5.2 token limits with the volume that the app expects at its peak.